**A second execution environment you did not add yourself**

An application built on the Claude API may define only one way to run commands, its own client-side shell tool, and still end up with two execution environments. The extra one is Anthropic's code execution sandbox, which shares no files or variables with the developer's shell. Distinguishing the two in the system prompt matters especially here. The cause is the web search tool or the web fetch tool in the request, since both turn on code execution automatically.